**Until now my `content` has always been a plain string like "Hello, Claude". Where would a picture even go?**

Change `content` from a string to a list of blocks. In a Claude Messages API request, a user message with a picture holds an image block, `{"type": "image", "source": {...}}`, and a text block with your question. The `source` object says where the image comes from.

```python
messages = [
    {
        "role": "user",
        "content": [
            {
                "type": "image",
                "source": {
                    "type": "url",
                    "url": "https://platform.claude.com/docs/images/vision-example.jpg",
                },
            },
            {"type": "text", "text": "What is in the above image?"},
        ],
    }
]
```

Pass that list as `messages` to `messages.create` in the Python SDK. Anthropic's own vision example uses this order, with the image block first and the text block second, which matches the question's wording, "the above image."